A customer-billed request, in the Linked billing beta of Claude Platform OAuth, is a Claude API request whose `billing_policy` has `bill_to` set to `"user_profile"`. It ends in one of two ways: the linked customer's organization is charged, or the API refuses the request. The cost never shifts to your own organization as a fallback. When the refusal comes from `/v1/messages`, your code finds the reason in `error.details.error_code`.